Upgrading an app built on the Flutter Zoom Video SDK calls for five checks. The wrapper's version metadata and changelog are compared with what the package actually contains, API enum names and helper method signatures are validated again, and the lifecycle is re-tested. Event constants and error handling mappings then get another check, and smoke tests are re-run for whichever features the app uses. These five steps form the upgrade checklist on the Version Drift page of the partner-built Zoom plugin for Claude.